**My review bot needs to read a codebase and then open a PR with its fixes. Is that one feature in Claude Managed Agents or two?**

Two pieces, used together. The first is a `github_repository` session resource: you list it when creating a session, and the repository is mounted into that session's sandbox, where the agent has a clone it can read. The second is the GitHub MCP server, which you declare on the agent itself. That connection is what the agent uses for making pull requests.

A simple way to keep them apart: the mount belongs to the session and supplies the code, while the MCP server belongs to the agent definition and supplies pull requests. Claude Managed Agents is in beta, under the header `managed-agents-2026-04-01`.